The SDK Upgrade Workflow in the partner-built Zoom plugin (anthropics/knowledge-work-plugins) ends with three operating rules for upgrading Zoom SDK integrations. Never assume that only the latest release notes are sufficient. Always process the intermediate releases between the customer's version and the target. For production upgrades, prefer the smallest-risk path over the fastest path.